**403 and 503 responses to a Workspace update**

Most endpoint-specific failures of a Workspace update on the Claude API use status 400 or 409, but error handling for the beta Update Workspace endpoint also needs to cover 403 and 503. With a 503, the code in `error.details.error_code` can be either `change_outcome_unknown` or `authorization_check_unavailable`. With a 403, there is a single endpoint-specific code, which is `sandbox_egress_restricted`.